Three days have passed since a construction firm's network administrator, Owen, published the record Claude asked for, and the company domain still reads "Pending." Global DNS propagation can take 24-48 hours, so waiting longer is unlikely to help.

This is domain verification for single sign-on (SSO), available for Claude Team plans, Enterprise plans and Console organizations. One check for a stuck domain is whether the TXT record exists at the root. Owen looks up the domain's TXT records with a tool such as DNSChecker (dnschecker.org) and looks for one beginning with `anthropic-domain-verification-` on `yourdomain.com`, not on `www.yourdomain.com` or another subdomain.

If no such record appears, it may have been added at the wrong host or may not have propagated yet. Owen finds his under `www`, adds it at the root, waits, and clicks "Refresh."